Seconds after merging her new risk question and its rule, a data engineer opens a draft pull request to see a rating. She isn't sure when to expect it or where to look.

Claude Approvals (public beta for Team and Enterprise organizations) calls her question a custom classifier: a Claude model answers it for a pull request. To see an answer from a newly merged one, she waits five minutes after merging the definition and the rule that names it. She then opens a non-draft pull request that changes a file matching the rule's `paths` patterns.

The classifier gets its own line in one of two places. In Claude's comment, it is under **Classifier results**. In the summary of the Claude Approvals check, it is under **Advisory classifiers (not counted toward this verdict)**. At first the line reads "no result recorded yet".